**Does Anthropic have any official learning material, or is it just API docs? I'd like something structured.**

Yes. Anthropic publishes its educational courses in the GitHub repository anthropics/courses. The repository's README opens by welcoming readers to "Anthropic's educational courses" and says that it currently contains five courses. Those five are Anthropic API fundamentals, Prompt engineering interactive tutorial, Real world prompting, Prompt evaluations, and Tool use. Between them they cover working with the Claude SDK, key prompting techniques, building complex prompts, measuring prompt quality, and implementing tool use with Claude. The structure you are asking about comes from the README too, since it suggests an order in which to complete the five.